`sandbox.filesystem.allowRead` is the Claude Code setting that re-opens reading for sandboxed commands at specific paths. It applies inside a region that `sandbox.filesystem.denyRead` blocks or that is hidden by default. The value is an array of path strings, and it is unset by default. A broad `allowRead` directory doesn't cancel a `denyRead` entry inside it: that entry, exact or wildcard, stays blocked.